### Reading a failed delivery to a cloud session

If a message sent from your terminal doesn't reach a Claude Code cloud session, the output names the session's ID and then the reason, in the shape `failed to send message to cloud session <id>: <reason>`. Errors from the CLI in this situation begin with the prefix `Error: `. You get this formatting when you run `claude` with the `--cloud <session-id>` option, both with the `-p` flag and without it.